**Tripwires for hand-listed fields**

A tripwire, in the CLAUDE.md of anthropic-sdk-typescript, is code that stops compiling when the spec changes a generated type without the matching hand-written list. The document counts it a common mistake to hand-list generated fields with no tripwire in cases where a missed member would cause a bug. Enforcement comes from `tsc`, not from the test runner, and it happens through this script:

```sh
./scripts/lint
```